**Console requests that skip IAM action checks on Claude Platform on AWS**

IAM action checks don't apply to every Claude Console request on Claude Platform on AWS. Viewing token usage, cost breakdowns, request logs, spend limits, or the HIPAA compliance card sends traffic straight to Anthropic. Most of **Compliance**, **Agents overview**, and **Rate limits** behaves the same way, though the **Compliance API** toggle, the agent list, and the **Request higher limits** button remain governed by IAM actions. What separates the two groups is whether the request passes through the AWS gateway.